A directs/controls test for divided or joint patent infringement (§271(a)) is drawn from the en banc decision *Akamai Techs., Inc. v. Limelight Networks, Inc.*, 797 F.3d 1020 (Fed. Cir. 2015). For inducement (§271(b)), the paired authorities are *Global-Tech Appliances, Inc. v. SEB S.A.*, 563 U.S. 754 (2011) and *Commil USA, LLC v. Cisco Systems, Inc.*, 575 U.S. 632 (2015). This matching of issues to cases comes from Step 5 of `/claim-chart`, the claim-charting skill in the litigation-legal plugin of Anthropic's claude-for-legal repository, where these issues are flagged without an opinion.